After trimming half the system prompt from a recipe-substitution assistant on the Claude API, a developer times one request before and after. The reply arrives sooner, and he drafts a message to the team declaring success.

The message is premature. A timing says nothing about quality: it shows that the answer came faster and cannot show whether the answer is still right. The deleted text may have held instructions that the assistant needed. Timing one request shape is a valid and cheap way to see the speed effect of a shorter prompt, caching or a per-call setting. The change still has to pass the project's eval, its quality test set, before it counts as a win.

So he runs the trimmed prompt through the eval. If the project has no eval, the change stays a proposal, and its timing is labeled "quality not checked".